**Do I need to change any Google settings before enrolling in EFS?**

The answer depends on the projects. Brand-new ones can skip the step, as the relevant settings begin in the off state. For other linked projects, check each one, because Anthropic can retain a project's requests outside your bucket if either setting is on for Claude models. Users of the Cyber Verification Program should speak with their account team before making a change. The two settings in question, for Enterprise Frontier Safeguards (EFS, beta) on Google Cloud, are Google's data retention and data sharing.